Text exported from a previous AI provider ends up in Claude as individual memory entries, built from the key information that Claude extracts. The memory panel is where you review them, which is useful because imports are experimental, remain in active development, and may not always be incorporated successfully. To set this in motion, paste the exported text into the import flow's text box and click "Add to memory."